**How to start a chat session with the Python MCP tutorial client**

These steps run `client.py`, the command-line chatbot from the Model Context Protocol (MCP) Python client tutorial. It connects Claude to the tools of an MCP server.

1. **Pass the server's start command as arguments.** Everything after `client.py` is the command that launches the server:

   ```bash
   uv run client.py uv --directory /path/to/server run server.py # Python server
   uv run client.py node /path/to/build/index.js # Node.js server
   ```

2. **Use `--directory` for a `uv` project.** A Python server managed by `uv` needs its own dependencies, and the form `uv --directory <folder> run <file>` gives it those. For a weather server in a neighboring folder:

   ```bash
   uv run client.py uv --directory ./weather run weather.py
   ```

3. **Watch the startup.** The client starts the server, connects to it, lists its tools and opens an interactive chat, where you enter queries, see tool executions and read Claude's responses.

4. **Wait for the first answer.** It can take as long as 30 seconds, because the server is initializing, Claude is processing the query and tools are running. The delay is normal, so do not interrupt the process. Later answers usually arrive faster.

5. **Control the session from the prompt.** Enter `clear` to begin a fresh conversation and `quit` to leave. If a query fails, the client prints the error and the session continues, so you can type another one. Ctrl-C ends the client immediately.